**When prompt evaluation pays off**

Prompt evaluation, the automated testing that measures how effective a Claude prompt is, requires more upfront investment in time and resources than limited manual testing. The investment pays dividends when an application needs reliable, production-ready prompts that work consistently across diverse user inputs. That need is the condition under which the added cost is repaid.